Which parts of a managed agent setup does a customer's own key protect on Claude Platform? It encrypts the agent's configuration, its environment, webhooks, every session with its events, dreams (a research preview), and beta memory stores down to individual memories and their versions. It doesn't encrypt vault credential values such as OAuth tokens, for which Anthropic's key is used. This is how customer-managed encryption keys (CMEK) apply to Claude Managed Agents, a beta product.